Andre's client holds a large block of her former employer's stock plus a sizable cash balance. Her overall allocation is near target, and he wonders whether a review would mention either item.

The drift analysis in the portfolio-rebalance-review skill of Anthropic's Claude for Financial Advisors plugin looks beyond band breaches. It also flags concentrated single positions, cash drag, and style drift within an asset class. A single position is flagged when it is above 10% of the household.

The wording of that flag is prescribed. Claude must name the 10%-of-household level as this review's own flag, never as a standard or usual threshold. If the client's stock exceeds 10% of the household, Andre sees it described as above this review's flag, and her cash balance can be flagged separately as cash drag.